# Worked Example: Taking a Zoom Granular Scope Apart

Zoom OAuth limits API access with scopes, and its Granular scopes have four parts. The OAuth skill of the partner-built Zoom plugin (in Anthropic's knowledge-work-plugins repository) gives the pattern as:

```
{service}:{action}:{data_claim}:{access_level}
```

Take `recording:delete:recording_file:admin` and read it from left to right.

1. **service** is the API category, such as meeting, user or recording. Here it is `recording`.
2. **action** is the operation, such as read, write or delete. Here it is `delete`.
3. **data_claim** is the specific data type, such as meeting, participant or invite_links. Here it is `recording_file`.
4. **access_level** is the scope of access. Here it is `admin`.

Put together, the scope deletes recording files account-wide. The same reading applied to `meeting:write:invite_links:admin` gives a scope that creates invite links for the account.

The last part takes values such as `user`, `admin` and `account`. With `user`, as in `meeting:read:meeting:user`, the app reaches the user's own data. With `admin`, as in `meeting:write:meeting:admin`, access is account-wide. With `account`, as in `account:read:settings:account`, the scope concerns account settings.

This precision is the reason Granular scopes exist. The Classic scope `meeting:write:admin` is broad: it grants all meeting write permissions account-wide, including create, update, delete and settings. Granular scopes split that up. `meeting:write:meeting:admin` only creates or updates meetings, `meeting:delete:meeting:admin` only deletes them, and `meeting:write:settings:admin` only updates settings. The skill applies the principle of least privilege here, advising developers to request only the granular scopes they need.